A sitrep, in the claude-tag-oncall plugin for @Claude in Slack, is a short situation report on a live incident. The plugin's README suggests asking for one with "@Claude sitrep" during a real incident whenever someone joins late or a stakeholder asks where things stand. It also suggests letting the skill keep the cadence, with a phrase such as "every hour until resolved", so that the person running the incident doesn't have to.